Claude Mythos 5.2 costs the same as Claude Fable 5.2. MTok means one million tokens, and all amounts are in USD.

| Item | Price |
| --- | --- |
| Base input | $8 / MTok |
| 5-minute cache writes | $10 / MTok |
| 1-hour cache writes | $16 / MTok |
| Cache reads | $0.20 / MTok |
| Output | $40 / MTok |

These five rates apply to both models, so choosing between them doesn't change the token price.